**Q: I'm new to Zoom bots and keep seeing "OBF" mentioned. What is it, and why does it exist?**

OBF stands for On-Behalf-Of. The bot-authentication reference in the Meeting SDK skill of the partner-built Zoom plugin for Claude (in the anthropics/knowledge-work-plugins repository) describes an OBF token as a Zoom credential that ties your Meeting SDK bot to a specific user who is present in the meeting. The bot joins on that person's behalf.

According to the reference, Zoom introduced the token for accountability and transparency: it makes clear that an SDK app belongs to a particular person in the meeting. An OBF token does not replace the JWT signature, which every Meeting SDK join still requires.